Last month an Owner at a pharmacy software firm switched on a speed option for his Claude Code users. The firm has since tightened its setup for patient data, and he assumes the option switched off by itself.

It didn't. The option is fast mode in Claude Code, which is in research preview. The firm's Claude Enterprise organization now has the HIPAA configuration applied, the setting that brings local Claude Code and Cowork under its Business Associate Agreement (BAA) with Anthropic. Fast mode is off until an Owner turns it on in Organization settings > Claude Code, and applying the configuration doesn't change that setting.

The BAA doesn't cover fast mode, so protected health information (PHI) must stay out of it. He should review the setting there, and tell members to keep PHI out while it is on.